Out of habit, a developer at an event-catering business drafts a `POST` with a JSON body to pull Claude security control results into a deployment checklist, then stalls over what belongs in the body.

The Security posture endpoint of the Claude Compliance API takes a `GET` instead, with the organization named in the path: `https://api.anthropic.com/v1/compliance/organizations/{organization_id}/security_posture`. A cURL request sends two headers:

```bash
curl --fail-with-body -sS \
  "https://api.anthropic.com/v1/compliance/organizations/91012d09-e48b-438e-a489-1bebfd8fa6f9/security_posture" \
  -H "x-api-key: $ANTHROPIC_COMPLIANCE_ACCESS_KEY" \
  -H "anthropic-version: 2026-10-21"
```

The `x-api-key` header carries a Compliance Access Key that covers the organization and holds `read:compliance_org_data` or `read:org_audit`. The `anthropic-version` header is required, and leaving it out returns 400. The developer swaps the example ID for the `uuid` of a linked organization from List organizations and adds no query parameters, since any of them also returns 400.